A logistics company built a report that counts how often staff talk to Claude in Slack, and the totals came out higher than anyone believed. The script counted every `user` message in the Claude Tag transcripts returned by the Compliance API's remote session endpoints.

In Claude Tag, some messages reach a session outside a person's turn: messages from other Claude sessions and Slack posts from other bots. Most of these come back with the role `user` plus a `delivery` object, which says how the message arrived and, where recorded, who sent it. The script can set those aside:

```python
delivered = [m for m in messages if m["role"] == "user" and m.get("delivery")]
```

The messages left over are still not guaranteed to be human-written. These endpoints are available only to Claude Enterprise organizations.